Kwame, a site reliability engineer, inherited a Claude Code add-on with several event handlers. He wants to know which of them are able to stop an action from going ahead, and whether each of those has a catch handler attached.

The add-on is a mod, a Claude Code plugin (v2.1.287 or later), and its handlers are called hooks. `claude plugin validate` inspects a mod by static analysis, with no session and without running its code:

```bash
claude plugin validate ./first-mod
```

Among the lines the output can include is `gating hook`. Such a line names a hook that can refuse an action and states whether it has a `.catch` handler. For example:

```text
gating hook without .catch: tool.call
```

This tells Kwame that the mod's hook on `tool.call`, the event that fires each time Claude is about to use a tool, can refuse an action and has no `.catch` handler.